Claude Enterprise has four distribution controls for skills: Owner provisioning, Skill sharing, Share with groups, and Publishing. A skill is a folder of instructions, scripts, and resources that Claude loads when a task calls for it, and these four controls govern how one spreads through an organization. Each is a separate control. Taken together they make up the organization's customization posture, meaning its rule for who may create, share, and scale customizations such as skills and plugins.